**Learning that a permission prompt is waiting in an SDK session**

When a permission prompt is pending in a session run through the Claude Agent SDK for TypeScript, a hook can tell the host about it. The interactive REPL had this behavior first, and release 0.3.233 brought the SDK path in line with it. The kind of hook that fires for the pending prompt is the Notification hook.